**Two kinds of slow work in one agent client: where does each go?**

*So I've got a mix. One custom tool awaits a slow async HTTP call, and approvals come from a blocking terminal prompt. Both sit in my Rust loop that reads Claude Managed Agents events. Same treatment for both?*

Both should leave the loop, but by different routes. The async tool belongs in `tokio::spawn`. The terminal prompt is blocking code, so it belongs in `spawn_blocking`.

What you gain is a loop that keeps reading the session's event stream, the one opened with the beta call `client.beta().sessions().events().stream(&session.id)`. If the work stays inline, the loop answers only one call at a time. The rule covers approvals as much as tools: choose by whether the code is slow and whether it blocks.